**Which redirect URI to register for terminal OAuth testing**

Static OAuth clients, CIMD (Client ID Metadata Document) setups and enterprise-managed IdPs can't work with a redirect address that is only decided at run time. For that reason the terminal Inspector listens on the same port every session, and a single registration is enough. Copy the value character for character: writing `localhost` in place of `127.0.0.1` produces a URI that the authorization server considers different, and only an exact match is accepted. Unless you override it, the callback listener of the MCP Inspector TUI uses:

```
http://127.0.0.1:6276/oauth/callback
```